Halfway through a session, Claude moved into a separate working copy of the repository to try a refactor. Tomás edited the style-checking script in that copy, yet the automatic check after each edit behaved exactly as before.

This is the expected behavior of Claude Code hooks. When Claude enters a worktree during a session, the `${CLAUDE_PROJECT_DIR}` placeholder doesn't move; it keeps pointing at the directory the session started in. A hook command such as

```text
${CLAUDE_PROJECT_DIR}/.claude/hooks/check-style.sh
```

still runs the script from that original directory, so that is the copy Tomás needs to edit. The worktree's path reaches the hook through the `cwd` field of its input JSON instead. Starting with the `--worktree` flag differs, since the worktree is then the starting directory. A worktree session started from the desktop app is a separate case that this rule doesn't settle.